**What's the command timeout in a Claude Code cloud environment? I assumed the cloud had its own special limit.**

It doesn't. An Anthropic-hosted cloud environment sets no command timeout of its own, so the defaults of the Bash tool, which Claude uses to run shell commands, apply to the session. Under those defaults, Claude waits 2 minutes for a foreground command. Claude can also ask for a longer wait, up to 10 minutes.

These limits matter for long-running work such as a build, an install, or a test run. A three-minute test suite, for example, outlasts the 2-minute default but fits within the 10 minutes that Claude can request.